Several Timebase Atlas domains can import the same reusable definitions from a shared library. Those definitions may be entity types, properties, data types, enumerations, relationships or functions. To create a library of this kind, or to extend one that already exists, the Timebase Atlas plugin listed on the Claude marketplace provides a component named build-library.